**Getting the iOS Simulator into Code on Claude Desktop on 3P**

Developers who want Claude to build and run apps in the iOS Simulator from Code in Claude Desktop on 3P (third-party) need a Mac with macOS 15 or later and Xcode. An administrator should know two things before allowing it: the building and running happen outside Code's sandbox, and the model provider receives screenshots and app debugging data. The boolean that makes the simulator appear, supported from version 19.9903.0, is `iosSimulatorEnabled`.